**The `"error"` key in the support chatbot**

`"error"` is the dictionary key that signals a failed Claude API call in Anthropic's Python customer support example. `generate_message` surrounds `messages.create` with `try`/`except` and, on an exception, returns the dictionary in place of a response:

```python
except Exception as e:
    return {"error": str(e)}
```

`process_user_input`, which handles each customer message, tests for the key twice: after the initial call and after the follow-up call made once a tool has run. On a match, it returns an error message string rather than a reply.